The librarian of an orchestra's sheet-music app asks whether last night's rescue of the transposed parts worked. The developer ran `tar` against the agent session's working folder, saw an archive appear, and closed the terminal without reading what it printed.

An archive's existence isn't one of the checks. A `tar` copy of `/workspace`, the working folder of a session on a self-hosted Claude Managed Agents server, is verified in two ways:

1. The copy printed no error.
2. `tar -tf` lists the files that you expect.

For an archive named `parts.tar`, the second check is:

```bash
tar -tf parts.tar
```

The developer never saw the output, so the first check is still open, and repeating the copy while watching the terminal settles it. After both checks pass, the archive is unpacked in an empty folder.